Claude Managed Agents on the Claude Platform offered its features at two release stages as of Anthropic's May 19, 2026 announcement. Dreaming, the scheduled process that reviews sessions and curates agent memories, was in research preview, and developers had to request access to it. Outcomes, multiagent orchestration, and memory were in public beta as part of Managed Agents.